You can tell how a Claude Code plugin was loaded from the text after the `@` in its identifier. A plugin synced from claude.ai ends in `@synced`, a built-in one in `@builtin`, one found in a skills directory in `@skills-dir`, and a session-only one in `@inline`. A marketplace install carries its marketplace's name there, as in `formatter@my-marketplace`. This identifier is the `id` field of each object that `claude plugin list --json` prints.

```bash
claude plugin list --json
```